**Stopping silently dropped AgentCore logs**

To get AgentCore container logs into CloudWatch when they vanish without an error, the long-horizon coding agent demo (the archived repository anthropics/riv2025-long-horizon-coding-agent-demo) appends `-DEFAULT` to the log group name in two places in its Makefile and then runs `make update-runtime-env`. One place is the `aws.log.group.names` attribute and the other is the `x-aws-log-group` header. They live in the two OTEL environment variables, `OTEL_RESOURCE_ATTRIBUTES` and `OTEL_EXPORTER_OTLP_LOGS_HEADERS`:

```makefile
OTEL_RESOURCE_ATTRIBUTES = \
  service.name=$(AGENT_NAME),\
  aws.log.group.names=/aws/bedrock-agentcore/runtimes/$(AGENT_RUNTIME_ID)-DEFAULT

OTEL_EXPORTER_OTLP_LOGS_HEADERS = \
  x-aws-log-group=/aws/bedrock-agentcore/runtimes/$(AGENT_RUNTIME_ID)-DEFAULT,\
  x-aws-log-stream=runtime-logs,\
  x-aws-metric-namespace=bedrock-agentcore
```